Some topics and traps come back on a professor's exams again and again, while other topics taught during the semester seldom show up. A forecast treats the two groups differently. Recurring topics and trap patterns go under "Professor hobby horses to watch"; the rarely tested material goes in its own list, which students should neither skip nor give too much weight. Both lists belong to the forecast template of `exam-forecast`, a skill in the law-student plugin of Anthropic's claude-for-legal GitHub repository.